Oren, a technical writer, notices that the pet on his desk keeps going dark while he drafts. He worries about missing a permission request from Claude, and he also can't work out how to shut the thing down at night.

The claude-desktop-buddy device, Anthropic's example desk pet, powers its screen off automatically after 30 seconds of no interaction. The screen is kept on while an approval prompt is up, and any button press wakes it.

The Power button is on the left. On the normal screen, a short press toggles the screen off, and holding it for about 6 seconds does a hard power off, which is what Oren wants at night.

Two physical gestures also have effects there. Shaking the stick makes the pet dizzy, and laying it face-down makes the pet nap so that its energy refills.